`debug-plugins` is a skill in the claude-tag-troubleshoot plugin, which helps users set up and debug the @Claude agent. The skill is a step-by-step diagnostic that works in-container. It inspects three things: mount directories, the launch command and startup logs. From these it determines which of the configured plugins and skills loaded, which ones failed, and why they failed.